A chess analysis coach in Go lets Claude reason about positions and call an engine tool. Its developer wants earlier reasoning and earlier tool activity cleared from the conversation. He copied a request from a project that summarized history, swapped the edit, and left `compact-2026-01-12` in `Betas`.

That beta name belongs to compaction. Context editing, a beta capability of the Claude API, has two other edit types in the Anthropic Go SDK: `BetaClearToolUses20250919EditParam` for clearing old tool results and `BetaClearThinking20251015EditParam` for clearing thinking. Both need a different value.

```go
Betas: []anthropic.AnthropicBeta{"context-management-2025-06-27"},
```

The pairing is `context-management-2025-06-27` for the two clearing edits and `compact-2026-01-12` for `BetaCompact20260112EditParam`. Everything else keeps its place: the edits go in `ContextManagement.Edits` on `anthropic.BetaMessageNewParams`, and the request is sent with `client.Beta.Messages.New`.